Which key holds the ID? A developer on a gym's membership app keeps asking this while wiring up an agent that freezes accounts after a staff member agrees. Claude Managed Agents uses two client events here, and their ID fields have different names. A `user.tool_confirmation` has `type`, `tool_use_id` and `result`, which is `"allow"` or `"deny"`. A `user.custom_tool_result` has `type`, `custom_tool_use_id` and `content`. For a custom tool (one that the client runs), both fields take the same value: the `id` of the `agent.custom_tool_use` event that requested the call, something like `sevt_abc123`.

```python
confirmation = {
    "type": "user.tool_confirmation",
    "tool_use_id": event.id,
    "result": "allow",
}
result = {
    "type": "user.custom_tool_result",
    "custom_tool_use_id": event.id,
    "content": [{"type": "text", "text": "Membership frozen."}],
}
```

In the Anthropic Python SDK, each dictionary goes in the `events` list of `client.beta.sessions.events.send`, with the confirmation sent first.